Credentials and shell startup files live in a user's home folder, so allowlisting that folder, or a parent like `/Users`, exposes them to Claude in Claude Desktop on third-party (3P). Marking the entry `ro` doesn't fix this. A read-only entry is still readable, and it prevents changes to the home folder only in tasks in the Claude tab, not in Code sessions. Administrators should instead name specific working folders, for example `~/Documents/Claude`, when they fill in `allowedWorkspaceFolders` in the managed configuration.